**Every Monday I ask Claude in Slack for the same roundup of open items, and the result is finally how I want it. Do I have to keep asking by hand?**

Set it up as a routine. In Claude Tag, Claude working in your Slack workspace, a routine has Claude run a task on its own schedule, so you don't have to hand it over each time. The order to follow is the one you've already taken: get the task working first, then turn it into a routine. A roundup that already produces the result you want is at that stage.